**`@zoom/videosdk-react`**

`@zoom/videosdk-react` is the official React library for the Zoom Video SDK for Web. The Zoom plugin's video-sdk/web skill, in anthropics/knowledge-work-plugins, covers it in the React Hooks example, `examples/react-hooks.md`, and lists the hooks it provides as `useSession`, `useSessionUsers`, `useVideoState` and `useAudioState`. A separate file in the same skill, `examples/framework-integrations.md`, holds integration patterns for Next.js and Vue/Nuxt.